**Q: Two Zoom Cobrowse bugs landed on my desk: one user gets an invalid token, and one agent can't find the PIN. Where do I look for each?**

The fast decision tree in the Zoom plugin's Cobrowse preflight runbook (anthropics/knowledge-work-plugins repository) covers both. For the invalid token, check the JWT claim names and the signing secret. Required claims must be named exactly, for example `user_id`, not a custom alias. For the agent who cannot find the PIN, the cause it points to is a wrong PIN source or wrong session order. The PIN should come from the customer SDK's `pincode_updated` event, and the customer session should be active before the agent joins.